An undocumented body field does not have to sit at the top level of a Claude API request. To write `last_name` one level down, inside an object called `data`, you describe the location with the dotted string `data.last_name`. That string follows tidwall/sjson syntax and is called an sjson path. The Anthropic Go SDK request option that accepts such a path, plus the value to store there, is `option.WithJSONSet()`. Here it appears with a made-up `Foo` resource and a `params` value of the equally fictional type `FooNewParams`:

```go
client.Foo.New(context.Background(), params, option.WithJSONSet("data.last_name", "Doe"))
```